Once or twice a week suits most businesses for a scheduled CRM sweep, with the choice depending on how often the owner really talks to customers. A daily schedule is usually excessive, since too little new activity turns the report into noise that the owner stops opening. This is the cadence guidance for standing mode in the crm-autopilot skill of Anthropic's small-business plugin, which has Claude raise the question a single time at setup and not revisit it.